**Q: I'm new to this. What do I set up so customers can link their Claude Console organization to my app and pay Anthropic themselves?**

The feature is linked billing, which is in beta. The steps are:

1. Create an OAuth app in the Claude Console.
2. Under **What the app can do**, select "Bill and link to organizations."
3. Accept the Linked Billing Terms when prompted.
4. On the **Client authentication** tab, set up client authentication, an operator service account, and a default workspace.
5. Add a button such as "Link your Claude organization," using Anthropic's branding samples.
6. Create one user profile per paying customer organization.
7. On customer-paid requests, send the profile ID, the billing beta header, and `billing_policy` with `bill_to` set to `user_profile`.
8. Publish the app when you're ready for customers.